When a Zoom chatbot sends a message, the destination and account values come from the incoming webhook: `payload.toJid` fills `to_jid` and `payload.accountId` fills `account_id`. The sender is identified by `robot_jid`, which the example in the partner-built Zoom plugin's `build-zoom-team-chat-app` skill loads from `process.env.ZOOM_BOT_JID`. Together with a `content` object, these fields make up the JSON body that is posted, with a bearer token, to the Chatbot API endpoint `https://api.zoom.us/v2/im/chat/messages`.

```javascript
body: JSON.stringify({
  robot_jid: process.env.ZOOM_BOT_JID,
  to_jid: payload.toJid,
  account_id: payload.accountId,
  content: {
    head: { text: 'Build Notification' },
    body: [{ type: 'message', text: 'Deployment successful!' }]
  }
})
```